`level=WARN msg="stream disconnected; reconnecting"` is an expected log line in the claude-quickstarts OpenShell demo for Claude Managed Agents. It appears once, about ten seconds after a sandbox starts, because NVIDIA OpenShell reloads its settings at that point and closes the sandbox's open connections. The worker reconnects without losing a tool call. Later, about a minute after the agent finishes, the worker prints `session idle after end_turn; stopping` and exits.